**Is a small saving real?**

After lowering the effort setting on a Claude-powered gardening advice app, a solo developer sees one eval run come back slightly cheaper and slightly better. She wants to ship the change, but she has never run the same setup twice and cannot say whether runs wobble that much on their own.

An eval-driven cost-reduction search on the Claude API begins with the noise bar, a number that answers the question "how big must a delta be to be believed?" It is set before round 1. She runs the unchanged configuration repeatedly on the eval and watches how far score and cost move when nothing has been altered. That spread gives the number. From then on, a difference in score or cost counts as a result only when it is larger than the bar.